**Model Context Protocol (MCP) in Claude Code**

The Model Context Protocol, abbreviated MCP, is an open source standard for integrations between AI and tools. Claude Code uses it to connect to hundreds of external tools and data sources. Each connection goes through an MCP server, and those servers are what give Claude Code access to a user's own tools, databases, and APIs.